Customer-managed encryption keys, a HIPAA configuration and a hybrid deployment each rule out one Claude Enterprise feature, according to Anthropic's Claude changelog. That feature is smart reports, which group a team's Claude work into workstreams with spend, deliverables and points of friction. Anthropic's wording at general availability was that the reports "aren't currently available" with any of these three arrangements.